The chart selection guide in the data-visualization skill, part of the Data Analyst plugin in Anthropic's anthropics/knowledge-work-plugins repository, chooses a chart according to the data relationship being shown. A trend over time gets a line chart, or an area chart when cumulative values or composition are displayed. Comparison across categories gets a vertical bar chart, with a horizontal bar for many categories or a lollipop chart as alternatives. Ranking gets a horizontal bar chart; a dot plot also works, as does a slope chart when two periods are compared.